Before every request, Tomás counts tokens in his own code and strips old log dumps from his incident-response agent's history once the total gets large. He would like to retire that bookkeeping.

Tool clearing in the Claude API's context editing feature (beta) does this for him. The `clear_tool_uses` edit is trigger-based: he sets a token threshold, and once the conversation crosses it, the API clears the older matching blocks before the request reaches the model. In the Python SDK he passes these arguments to `client.beta.messages.create`:

```python
betas=["context-management-2025-06-27"],
context_management={
    "edits": [
        {
            "type": "clear_tool_uses_20250919",
            "trigger": {"type": "input_tokens", "value": 150_000},
            "keep": {"type": "tool_uses", "value": 1},
        },
    ]
},
```

Cleared results are replaced with short placeholders. The threshold should be high enough that clears stay infrequent, since each one invalidates the prompt cache from the edited point forward.